Rafael has written several instruction folders for local agents and now wants to publish them from a Model Context Protocol (MCP) server. He goes looking for MCP-specific rules on folder layout and metadata, expecting to rewrite everything.

There are no such rules to find. The MCP Skills Extension proposal (SEP-2640, created 2026-04-23) defines only the transport binding, that is, how skills travel over MCP. Directory structure, YAML frontmatter, naming rules and the progressive disclosure model, which governs how hosts stage content into context, all come from the Agent Skills specification. The extension neither redefines that format nor constrains or extends it, and later revisions of the Agent Skills specification apply automatically. Rafael should write to the specification at https://agentskills.io/specification, and folders that already conform to it need no separate MCP format.